Disconnecting the workspace and uninstalling the app are the two ways to delete a Slack workspace's data when an organization stops using Claude Tag. On Slack Enterprise Grid, an uninstall doesn't always delete it. Letting a plan lapse, turning Claude Tag off, or no longer using it doesn't delete anything on its own, apart from what a retention period for sessions removes.